**`waypoints/assessment.json`: top-level layout**

`waypoints/assessment.json` is the consolidated assessment waypoint written at Step 8 of the Intake & Assessment subskill in the anthropics/healthcare Prior Authorization Review skill. It opens with three fields:

```json
"request_id": "...",
"created": "ISO datetime",
"status": "assessment_complete",
```

Five sections follow. `request` holds the `member`, `service` and `provider` details. The other four are `clinical`, `policy`, `criteria_evaluation` and `recommendation`, which cover the extracted clinical data, the coverage policy, the per-criterion results and the recommended decision.